Conversations from months back may already contain the right present, mentioned in passing by a family member and then forgotten. Checking them before brainstorming begins means those ideas are on hand from the start. To do this with Claude, a shopper using Claude for Desktop on a Mac installs the Read and Send iMessages extension first, then asks Claude to search past messages for anything that looks like a gift hint.